`anthropic.Anthropic()`, called with no arguments, builds a Python SDK client that can call the Workload Identity Federation (WIF) endpoints of the Claude Admin API. The SDK, like the `ant` CLI, sends the `org:admin` access token it finds in `ANTHROPIC_AUTH_TOKEN`. While `ANTHROPIC_API_KEY` is set, both use the key and not the token, so unset it. In an automated workload, both clients perform the federation token exchange themselves. A curl workload mints its own token and keeps it in `ANTHROPIC_AUTH_TOKEN`.

```python
import anthropic

client = anthropic.Anthropic()
service_accounts = client.organization.service_accounts.list()
```